**Q: I can't remember what I told the privacy-legal plugin during setup. If I run `/privacy-legal:customize`, how will I know what there is to change?**

You don't need to remember it. The `customize` skill in the privacy-legal plugin of anthropics/claude-for-legal tells Claude to show a "customizable map" of your profile, with a one-line summary of each current value. The map has nine groups:

1. Company / who you are
2. Risk posture
3. People
4. DPA (data processing agreement) playbook
5. Privacy policy commitments
6. PIA (privacy impact assessment) house style
7. DSAR (data subject access request) process
8. Workflow
9. Integrations

After showing the map, Claude is to ask: "What would you like to adjust? Pick a section, or describe the change in your own words."